The matter-workspace skill of the regulatory-legal plugin, in the anthropics/claude-for-legal repository, does not auto-route outputs. It tells the substantive skill, the one doing the legal work, which folder is active; the substantive skill decides where to write and what to put there. The matter-workspace skill also does not decide whether reading across matters is appropriate. It reads the `Cross-matter context:` flag in the practice-level CLAUDE.md and obeys it.